**We keep a few older Claude models in production, all with hand-set thinking budgets. On which ones can I get reasoning between tool calls?**

Setting a budget by hand is manual extended thinking (`type: "enabled"` with `budget_tokens`), and reasoning between tool calls is called interleaved thinking. To combine them, add the `interleaved-thinking-2025-05-14` beta header to the Claude API request. These models honor it:

- Claude Sonnet 4.6, although the header is deprecated on this model
- Claude Opus 4.5, a model that is deprecated on Anthropic-operated platforms
- Claude Sonnet 4.5, which is retired except on Amazon Bedrock (`bedrock-runtime`)
- Claude Haiku 4.5

Claude Sonnet 4.6 also supports adaptive thinking, which interleaves automatically without the header. Claude Opus 4.6 is absent from the list because it interleaves only with adaptive thinking.